**Arguments of `anthropic_service_accounts`**

The `anthropic_service_accounts` data source in the Anthropic Terraform provider takes two arguments, `include_archived` and `max_items`. Both are optional, and the schema lists no required arguments at all. The first is a Boolean that concerns archived resources, and the second is a Number that caps how many items are fetched. A block may set both, one or neither.

```hcl
data "anthropic_service_accounts" "example" {
  include_archived = true
  max_items        = 10
}
```